A user reading search results needs to know how far the answer reaches, so Claude is instructed to say which tools were searched when it reports results. Supporting this is a running record, kept during the session, of whether each tool is available, not connected or rate limited. Both practices fall under source health in the source-management skill of Anthropic's Enterprise Search plugin.